An in-house counsel remembers that her team saved a search with "vendor emails" somewhere in its title. She knows it only by that rough name, and she suspects that more than one search is called something similar.

The Epiq Discover tools for Claude, listed in the Claude marketplace for the Epiq Discover eDiscovery platform, accept names. Six kinds of item can be given this way: a project, a saved search, a folder, a tag, a coding form and a production template. The name is resolved server-side, meaning that the matching of name to item happens on the server. When a name is ambiguous, the tool returns the list of candidates. In her case an ambiguous saved-search name would bring back the candidate searches, and she could then say which one she meant.